`client.organization.invites.delete` is the Python SDK form of the Admin API's `DELETE /v1/organizations/invites/{invite_id}`. Given a `pending` Claude Enterprise invite, it withdraws the invite, and the link in the invitation email is deactivated. The key must have `write:members`.

```python
import anthropic

client = anthropic.Anthropic()

deleted_invite = client.organization.invites.delete("invite_01QrStUvWxYzAbCdEfGhIj")

print(f"id: {deleted_invite.id}")
```

Both other states return 400. For an `accepted` invite, remove the member instead; an `expired` invite can't be withdrawn.